A web developer's agent has to call a service that requires a key. She would rather not place the key in the same environment where the agent runs code, yet the calls still have to authenticate.

Vercel Sandbox handles this for Claude Managed Agents. Vercel is one of the supported providers for self-hosted sandboxes, which Anthropic announced in public beta on May 19, 2026 as a way to run an agent's tools on customer infrastructure or with a managed provider. The Vercel Sandbox firewall injects credentials at the network boundary, so they never enter the sandbox. Managed Agents, for its part, handles the model, tools and session state. Anthropic's announcement also describes Vercel sandboxes as combining VM security, VPC peering and bring your own cloud with millisecond startup time.